Elena leads a team whose code-review bot calls Claude on Amazon Bedrock many times a minute. Each call opens with the same several pages of standing instructions about style and review priorities. To save money she has considered cutting those instructions down, although the reviews depend on them.

She can keep them and use prompt caching on the system prompt instead. A cache point is an entry that tells Claude to cache the work done for everything before it. In Python she appends one after the system text in the system list:

```python
system = [
  {"text": "You are a senior software..."},
  {"cachePoint": {"type": "default"}}
]
```

System prompts rarely change between requests, which makes them strong candidates. The initial request writes to the cache, and follow-ups read from it, provided the text is completely identical, reaches 1024 tokens, and is resent within the cache's 5-minute life.